# Two user turns in a row, and the 100,000 limit

If a Claude API request places two `user` turns back to back, the API merges them into one turn, and the same happens with adjacent `assistant` turns. The models themselves are trained on conversations that alternate between those two roles. The conversation may be a lone `user` message or many turns, with a ceiling of 100,000 messages per request. Each entry needs a `role` and `content`, and the array is passed as `messages`, for example to the beta `POST /v1/messages/count_tokens` endpoint.

```json
[{"role": "user", "content": "Hello, Claude"}]
```